**How the orchestration layer finds a generated workbook**

For the orchestration layer to collect a spreadsheet from a headless managed-agent run, it needs to know where the file was saved. Two instructions settle this. The file goes in `./out/`, a directory created first if it is missing, under a name of the form `./out/<name>.xlsx`. Claude's final message then reports that relative path, for example `./out/model.xlsx`. These rules form the output contract of xlsx-author, a skill in the earnings-reviewer plugin of Anthropic's financial-services GitHub repository.